# Decision guide: removing things in Canopy

Canopy's build plan, `prompts/canopy/BUILD_PLAN.md` in Anthropic's archived repository anthropics/riv2025-long-horizon-coding-agent-demo, specifies a project management app in which removal works differently depending on what is being removed.

**One issue.** Deleting asks for confirmation and offers to archive instead. If the issue is simply in the wrong project, moving it changes the project and updates the issue's key prefix.

**Many issues.** Bulk operations act on a multi-selection. They can delete the selected issues, and they can also change assignee or priority, add or remove labels, or move the issues to a sprint.

**A label or custom field.** Both are managed in project settings, alongside general settings, issue types, components and workflow settings (board columns, status mapping and allowed transitions). Deleting either one shows an impact warning.

**A project key.** It cannot be edited after the project is created, so it has to be chosen correctly at the start.

**A whole project.** The "danger zone" of project settings holds three actions:

| Action | What the plan says |
|---|---|
| Archive project | Reversible |
| Delete project | Irreversible, requires confirmation |
| Export project data | Produces JSON |

Archiving is the choice when the project may be needed again.

**Everything.** Data management, part of the user profile settings, offers clearing all data, which resets the app. The same area exports all data as a JSON backup and imports data to restore from a backup. This export covers all data, whereas the danger zone's export covers one project.